Charity research in Claude does not have to stop at one country's borders. Benevity's database of verified nonprofits contains organizations from around the world, so international groups can be looked up just as local ones can. Users on any paid Claude plan reach this worldwide set of nonprofits by enabling the Benevity connector.